A dental-supply distributor has switched off its order-lookup assistant, and the cloud administrator's first instinct is to revoke the permissions that let Anthropic reach the company's Amazon S3 bucket. That revocation belongs at the very end. The bucket is customer-owned storage for Enterprise Frontier Safeguards (EFS), a beta feature of Claude Platform, and leaving it through the Admin API follows a fixed sequence:

1. Detach the bucket from every workspace that uses it.
2. Keep the bucket while it drains.
3. Delete the bucket's External Storage, which is Anthropic's record of the bucket.
4. Remove Anthropic's access by removing the bucket's IAM roles.

The roles come off last because the bucket and Anthropic's access to it have to stay in place until the External Storage delete finishes. An organization that can't delete the External Storage should speak with its Anthropic account team before touching the roles.